**Q: I'm the Primary Owner of our Claude Enterprise organization, and everyone emails me about seats because my name shows up in their account settings. Can I get something else displayed there?**

Yes, set an internal help contact. When a Claude organization has no contact set, members see the Primary Owner's name and email in Settings > Account, which is why the messages reach you. After a contact is saved, it appears there in place of your name and email.

The internal help contact is the person or team that members should ask about access, seats, and features your organization manages, and it can be a shared inbox. The setting is available on Team and Enterprise plans, and either you or an Owner can configure it.